While reviewing a teammate's pull request, a tech lead at an online retailer notices that the Terraform block reading their Anthropic private-network link sets no beta flag at all. She asks whether the request will go out without the header value that the feature uses.

The block is fine as written. The `anthropic_beta_tunnel` data source in the Anthropic Terraform provider, which reads an MCP tunnel (the link that lets Anthropic reach MCP servers inside a private network), always sends `mcp-tunnels-2026-06-22` in the `anthropic-beta` header. Nobody needs to list that value by hand. The data source also has an optional `betas` argument, a List of String, for further values. Those are sent in addition to `mcp-tunnels-2026-06-22` and in addition to the provider's own `betas`, so the header draws on all three.